**Q: I've got my own graphics pipeline already. How does video reach my code if I draw it myself with the Zoom Meeting SDK on Windows?**

You'd use the self-rendered approach, built on `IZoomSDKRenderer` and raw data. As the partner-built Zoom plugin's Meeting SDK (Windows) skill in anthropics/knowledge-work-plugins explains it, the SDK still decodes the video internally. It then hands you raw YUV420 frames for each participant through the callback `IZoomSDKRendererDelegate::onRawDataFrameReceived(YUVRawDataI420*)`. Each frame carries pixel data as Y, U and V planes, and you also get metadata for width, height and rotation. From there you render with an engine of your choice, such as D3D11, OpenGL, Vulkan or GDI.